**The `finally` block in `run_team`**

`run_team`, the function that runs the lead agent and its helpers in the Python Claude Cookbook notebook "Multi-agent teams under latency pressure and budgets" (September 18, 2026), wraps the lead's run in `try`/`finally`. The `finally` block executes once the lead has answered, and also if the lead fails. It cancels the progress-printing task and every helper task, then awaits all of them, because helpers still at work are no longer needed.

```python
finally:  # the answer is in; helpers still running are no longer needed
    for t in [progress, *helpers.values()]:
        t.cancel()
    await asyncio.gather(progress, *helpers.values(), return_exceptions=True)
```